Two outputs have been judged head to head, and a technical writer improving a documentation skill wants to see which one came out ahead and on what grounds.

The skill-creator skill in Anthropic's claude-plugins-official repository records this in `comparison.json`, the output of the blind comparator. It is located at `<grading-dir>/comparison-N.json`, and it labels the two outputs A and B.

The file has five keys: `winner`, `reasoning`, `rubric`, `output_quality` and `expectation_results`. The first two give the verdict, as in the schema's example:

```json
"winner": "A",
"reasoning": "Output A provides a complete solution with proper formatting and all required fields. Output B is missing the date field and has formatting inconsistencies."
```

He reads those two lines for the outcome. The remaining three keys each hold one entry for A and one for B, which he opens for scores and detail.